**Q: A Claude Code plugin install died with "Could not move the new copy of this plugin version". Is the plugin I had before still usable?**

Read the rest of the message, because Claude Code states what happened to the copy that was installed earlier. There are three outcomes after `Could not move the new copy of this plugin version into <path>`:

- `The previously installed copy was moved back` means the version you had is still installed.
- `had to be removed first`, `was not moved back`, or `could not be moved back` means that plugin version isn't installed until an install succeeds.
- No sentence about an earlier copy means there wasn't one, so the version isn't installed yet.

In the second and third cases, you need a successful install before you have that version.